**Two calls for one web search turn in Python**

A web search turn that hits the server-side iteration limit needs a follow-up call. The Anthropic Python SDK code below targets `claude-opus-5-6`, sends no container ID and does not enable Resumable Messages (beta):

```python
tools = [{"type": "web_search_20250305", "name": "web_search"}]
question = {"role": "user", "content": "Search for latest AI news"}

response = client.messages.create(
    model="claude-opus-5-6", max_tokens=4096, tools=tools, messages=[question]
)

if response.stop_reason == "pause_turn":
    continuation = client.messages.create(
        model="claude-opus-5-6",
        max_tokens=4096,
        messages=[question, {"role": "assistant", "content": response.content}],
        tools=tools,
    )
```

The trigger for the second call is the stop reason `pause_turn`.